Sometimes a single step of a research workflow is where a scientist's judgment counts most, for example the interpretation of results. The scientist can hold on to that step and guard it, leaving the AI to frame the question, search the literature, plan and run the analysis, and draft the write-up. Among the five roles taught in Claude Academy's AI Fluency for Scientists (beta), this arrangement is named "You in the middle".